# Troubleshooting: requests are refused in Claude for Government

**Symptom:** An organization's usage on self-managed seat tiers stops working.

Begin by checking how far the problem reaches across the organizations that share the billing account, the pool of credit that they draw from.

## Only one organization is refused

Look at that organization's spend caps, which limit its spending from the account. Reaching a cap has no effect on other organizations on the same account, so an isolated stop is consistent with a cap.

Check both windows. The 5-hour cap and the 7-day cap are in force together, and reaching either one refuses the organization's usage until that window resets. Room under the 7-day cap does not help while the 5-hour cap is reached.

Ask whether a cap was edited recently. Edits apply at once, and a cap lowered beneath the current window's usage refuses the next request until the window resets.

**Fix:** Wait for the reset, or have a tenant administrator raise or clear the cap that was reached, which admits the next request.

## Every organization on the account is refused

The account may be out of balance, which stops usage on self-managed tiers in every organization on it. Search for earlier low-balance alerts. They are emailed to an organization's owners, or to tenant administrators when the organization has no owners.

## The cap seems to ignore some usage

Caps count usage on self-managed seat tiers only. Usage on Anthropic-managed seat tiers is covered by the seat price and is never counted against a cap.